Each month a patent-search tool feeds about 50 million tokens of filings to Claude Fable 5.1, and its founder wants to know what reading the same volume would cost after an upgrade.

Claude Fable 5.2 and Claude Mythos 5.2 share these input prices, in USD per million tokens: $8 at the base rate, $4 with batch processing, and $16 with fast mode. Claude Fable 5.1 and Claude Mythos 5.1 charge $10 at the base rate.

For 50 million uncached input tokens, that means $500 on Claude Fable 5.1 and $400 on Claude Fable 5.2. Batch processing brings it to $200, and fast mode raises it to $800. Fast mode applies to Messages API requests and is available only on certain platforms, including the Claude API for Claude Fable 5.2. Output tokens, cache writes, and cache reads have separate prices.